**Does `pending_configuration` mean my registration failed?**

*The Admin API returns that for the S3 bucket I added for Enterprise Frontier Safeguards.*

No. The bucket is registered, and it hasn't been activated yet. The Claude Console calls this state **Needs setup**, meaning **Test setup** hasn't passed. For an Amazon S3 bucket serving as customer-owned storage with Enterprise Frontier Safeguards (EFS, in beta), three `status.type` values describe the path into use:

| `status.type` | Console | Meaning |
| --- | --- | --- |
| `pending_configuration` | **Needs setup** | Registered, not yet activated |
| `available` | **Ready** | Activated, with no workspace using it |
| `active` | **Active** | At least one workspace is set to use it |

A fourth value, `draining`, marks a bucket that no workspace uses now but at least one did before.